Before month-end close, a senior accountant wants to know whether her new mappings leave any crypto transaction partly unbooked. The tres-erp-rule-suggestions skill, from the TRES Finance plugin for Claude Code, gives her a definition called full coverage. Every transaction should hit at least one inventory rule (asset-specific or catch-all), one income or expense rule, a fee rule and a gain/loss rule.

Several kinds of match are possible because the Tres Finance rule engine lets one transaction match multiple rules, each setting different account fields, and accumulates the accounts from all of them. A transaction might take its `inventory_account` from an asset rule, its `income_account` from a tag rule and its `fee_account` from a wallet rule. After rules are applied, the skill's optional validation checks that `no_account_matched` equals 0.